# Exit criteria for closing a setup-created CA ticket on Helm

Use this list for a Claude Enterprise MCP tunnel on Helm whose certificate authority (CA) came from the setup component. The stored CA has been deleted and setup has run again. Tick the items in order.

**[ ] The stored CA signed the stored certificate.** Here `ca.crt` is pulled from the `mcp-tunnel` Secret, and the first command overwrites any file of that name in the current directory. An install with your own CA skips that command and uses the new `ca.crt` you created.

```bash
kubectl -n mcp-tunnel get secret mcp-tunnel -o jsonpath='{.data.ca\.crt}' | base64 -d > ca.crt
kubectl -n mcp-tunnel get secret mcp-tunnel -o jsonpath='{.data.tls\.crt}' | base64 -d |
  openssl verify -no-CApath -no-CAstore -CAfile ca.crt &&
  kubectl -n mcp-tunnel rollout restart deployment/mcp-tunnel &&
  kubectl -n mcp-tunnel rollout status deployment/mcp-tunnel
```

Leave the box empty and revoke nothing unless `OK` is printed.

**[ ] The fingerprint is new.** Print it again and compare it with the recorded one. If the two match, revoke nothing, review the procedure's conditions and restart from **Delete the stored CA**.

**[ ] No old pod remains.** On Docker Compose, the equivalent is that each added host holds the new server certificate.

**[ ] A tool call through the tunnel passes.** The old CA and the setup tokens stay in place until this box is ticked.

**[ ] The old CA is revoked.** An Owner picks it by its old fingerprint under **Certificates**. Requests fail right away on any install still using it, until an Owner re-adds the CA or you replace it.

**[ ] Setup tokens are revoked.** Under **Setup tokens**, an Owner revokes each one obtained for this replacement that isn't revoked yet.

**[ ] The `tunnel-setup` Secret is deleted**, if one exists.